The `user` object on a Claude Compliance API local session describes the authenticated user at the time of the session. Its `id`, prefixed `user_`, is always set, so attribution survives after the account is deleted or the user leaves the organizations the key may read. Its `email_address` is null when the account has been deleted or the user is no longer a member of an organization the key may read. The messages endpoint does not resolve email addresses, so `email_address` is always null there.